When a scan blocks a build, the CI job for a brewery chain's recipe-scaling Claude plugin exits early. The developer plans to patch this by reading the live version's ID and sending it back. Half of that plan is right.

With the Plugins API (Claude Enterprise only), every run should finish by setting the version members are served, including runs that promote nothing and runs where the wanted version is already served:

```
POST /v1/organizations/plugins/{plugin_id}

{"served_version_id": "<the version you want served>"}
```

Each success sets the plugin's pin through the API again and cancels any wait. The ID must come from the pipeline's own record, so the job stores the ID of each version it sets. Copying the plugin's current `served_version_id` is unsafe, because that field might name a version saved in claude.ai. The Enterprise Admin API key needs `read:plugins` and `write:plugins`.